**Can I drop the encrypted advisor blocks from history? They look useless to resend, since nobody can read them.**

Keep them. With the Claude Messages API advisor tool (beta, header `advisor-tool-2026-03-01`), an `advisor_tool_result` block goes back in later requests exactly as you received it. The rule is the same for both variants: `advisor_result`, which holds plaintext in `text`, and `advisor_redacted_result`, which holds ciphertext in `encrypted_content`.

The encrypted form is unreadable to your application only. On the next request the server decrypts it and renders the advice into the prompt of the executor, the model that is running your request. So pass the full assistant content back, and don't trim, summarize or rewrite the result blocks, including the plaintext ones that you are able to edit.